Every shell command an agent issues and every file it writes needs a machine to land on. Claude Managed Agents, which is in beta, isolates that work inside a sandbox, for example a container. You decide who runs it: Anthropic can manage it in the cloud, or you can host it yourself. The resource that records this decision is called the environment.